A root script is how Claude Code's self-hosted Agent Proxy gets values from a secret manager that it can't read directly. The proxy reads AWS Secrets Manager and Google Cloud Secret Manager itself, so those two need no script. For every other secret manager, you write a script, run as root, that copies each secret into its own file. You then point to each file from the proxy's secrets file, the list of entries that tells the proxy where each credential value comes from, using `file:<path>` as the entry's `material` value.